**How to build and test a mobile app the way Juno's two founders do**

Juno, an AI health assistant for people with chronic illness, took shape in Y Combinator's Spring 2026 batch. The Claude customer case study on the company reports more than 100,000 patients onboarded since an October launch, with a two-person team building and maintaining the app in Claude Code. Their method can be written as steps.

1. **Write the design rules down.** Juno's front end began in Claude Design. The team wrote a spec named `design.md` that covers fonts, structure and colors, and Claude follows it when generating new screens.
2. **Ask for options, then apply taste.** The founders let Claude draft ten layouts, pick one, and refine it by hand. "We like to give Claude some free rein to experiment with what would be good UX and UI," said CEO Marshall Gould, "and then, using our own taste, we make it better."
3. **Hand off self-contained tasks.** Claude Cowork can take something like a pitch deck most of the way to done on its own.
4. **Parallelize heavy builds.** For complex work, the team kicks off large batches of agents, sometimes around 100 at once.
5. **Give the coding agent devices to test on.** Mobile testing is the hardest part for two people, given the long list of devices and screen sizes. Juno connects Claude Code through the Model Context Protocol (MCP) to mobile simulators that run in the cloud around the clock.
6. **Confirm each fix before shipping.** When a bug appears, Claude Code reproduces it across devices, applies a fix, runs CI/CD checks with a Claude Code review, and confirms the fix before release.